Moving to the background at the timeout, and not being stopped there, is how version 0.3.349 of the Claude Agent SDK for TypeScript began to treat one kind of command that it had previously blocked from running at all. The release both allowed these commands and changed their timeout handling. The commands in question are those that open with a long `sleep`.